Git is where a meal-kit company defines its clusters, and Argo CD keeps them in sync. A developer retiring Claude's private path to the recipe inventory finds shutdown tabs for Helm and Docker Compose only, and wonders which applies.

For a Claude Enterprise MCP tunnel, Argo CD installs follow the Helm instructions wherever Argo CD has none of its own. Stopping the tunnel stack differs in three ways. Automated sync gets turned off first. The commands then run without `helm uninstall` and without the `&&` before it:

```bash
kubectl -n mcp-tunnel scale deployment/mcp-tunnel --replicas=0
kubectl -n mcp-tunnel wait --for=delete pod --timeout=330s \
  -l app.kubernetes.io/instance=mcp-tunnel,app.kubernetes.io/component=gateway
```

Finally, when the pods are gone, the developer deletes this install's Argo CD Application. Should the wait time out, `kubectl -n mcp-tunnel get pods` is the check for a stuck pod before rerunning.